**Q: I'm new to srt and found `windows.sublayerGuid` among the Windows settings. I installed it the ordinary way on my own laptop, so am I right that I can leave it out?**

You are right. In the Anthropic Sandbox Runtime (srt), `windows.sublayerGuid` is the GUID of the WFP (Windows Filtering Platform) sublayer under which the filters were installed. When you omit it, srt uses the compile-time default.

There is one case for setting it: enterprise tooling installed the filters under a custom sublayer. The value is then the GUID of that custom sublayer. Like the other Windows-only settings, such as `windows.backend` and `windows.proxyPortRange`, it lives under the `windows` key of the configuration.